A fitness app's lockfile pins an older Claude TypeScript package, and the developer has copied a workout-logging tool definition from a newer project. She needs to know where the live-arguments flag goes in her version.

The flag is `eager_input_streaming: true`, which stops the Claude API from buffering each tool-input parameter until the end. Its placement depends on the `@anthropic-ai/sdk` release. From 0.136.0 onward, it is an option passed to the beta helper `betaZodTool`. Before 0.136.0, it has to be spread onto the tool that the helper returns.

```typescript
import { betaZodTool } from "@anthropic-ai/sdk/helpers/beta/zod";
import { z } from "zod";

// 0.136.0 and later
const logWorkout = betaZodTool({
  name: "log_workout",
  description: "Save a workout",
  inputSchema: z.object({ notes: z.string() }),
  run: async ({ notes }) => `Saved: ${notes}`,
  eager_input_streaming: true,
});

// before 0.136.0
const logWorkoutOld = {
  ...betaZodTool({
    name: "log_workout",
    description: "Save a workout",
    inputSchema: z.object({ notes: z.string() }),
    run: async ({ notes }) => `Saved: ${notes}`,
  }),
  eager_input_streaming: true,
};
```

Checking the installed version number against 0.136.0 settles which form to keep.